**Q: Three quick ones on EFS ZDR ratings: which endpoint, starting when, and "not stored" by whom?**

EFS ZDR is the zero data retention arrangement under Enterprise Frontier Safeguards, and it's in beta.

- **Endpoint:** For EFS ZDR, the Claude API feature eligibility tables cover `api.anthropic.com` only.
- **Start:** The arrangement applies once your organization's setup takes effect.
- **Storage:** "Not stored" means that Anthropic doesn't store the data. Sealed Safety Data goes to your own storage.

One warning goes with this setup: don't send protected health information (PHI) to a workspace that uses EFS.